**Why two dropped blocks, at `messages.1` and `messages.3`, when I made only one change on the third call to `claude-opus-5-6`?**

A single change invalidates the thinking blocks that sit after it, and a new `system` prompt precedes all of them. In a three-turn session with the `thinking-binding-controls-2026-08-01` beta header and `prefix_mismatch_behavior` set to `"drop_block"`, the first two responses have no `input_transformations` entries. The third, where `system` first appears, reports both earlier assistant turns:

```text
thinking_dropped messages.1.content.0 prefix_binding_mismatch
thinking_dropped messages.3.content.0 prefix_binding_mismatch
```

Your count might be lower, because `claude-opus-5-6` with adaptive thinking can skip thinking on a turn. Swap `"drop_block"` for `"error"` and that third request returns the 400 error saying the block is bound to a different conversation.